**Does the cache need special handling for a memory-enabled agent?**

Certain Claude API tools come with a caching note of their own. Tool search loads discovered tools as `tool_reference` blocks to preserve the prefix cache, code execution keeps container state independent of the prompt cache, and the computer use toolset needs `cache_control` on its toolset entry. No such note applies to the memory tool. As a standard client tool, it has no special interaction with prompt caching, so the answer for a memory-enabled agent is that the general breakpoint and invalidation rules are sufficient for this tool.